Multi-tenant isolation in the Microsoft 365 connector for Claude keeps Microsoft Entra tenants, the tenants that work or school accounts are tied to, cryptographically separated from each other. The connector uses a common-scoped multi-tenant configuration. Isolation is enforced through digitally signed access tokens, each of which binds a user to their organization's tenant.